A Claude Code panel in VS Code that stays on its sign-in screen is something developers may run into when their organization is managed from the Enterprise Admin Console and sends model requests through a gateway. The remedy is on the developer's side: update the Claude Code VS Code extension to 2.1.336 or later.